"Is the new toolset our only route?" asks the engineer at a regional sawmill. Her agent enters lumber orders into a desktop program, runs on Amazon Bedrock, and is due to move from Claude Haiku 4.5 to Claude Haiku 5.5.

On Amazon Bedrock she has two choices for computer use, the feature that lets Claude operate the program. The first is the `computer_toolset_20260801` toolset, declared as `{"type": "computer_toolset_20260801"}`. The second is the `computer_20251124` tool, which Claude Haiku 5.5 also accepts on Amazon Bedrock when the request carries the `computer-use-2025-11-24` beta header.

Keeping her current setup is not an option. Claude Haiku 5.5 answers a request that declares `computer_20250124`, the Claude Haiku 4.5 tool, with a 400 error. She also updates the model ID: `global.anthropic.claude-haiku-5-5` on `bedrock-runtime`, or `anthropic.claude-haiku-5-5` on `bedrock-mantle`.